Picture two outdated Claude model names left in the same codebase, both called through the Messages API on the Claude API. Requests naming the first come back with a 404 `not_found_error` because that model is no longer available: Anthropic's term for its state is Retired. Requests naming the second still go through, although Anthropic has stopped recommending that model and says it is likely less reliable than the fully supported Active models. The second model's state is Deprecated.